Always-on thinking describes Claude models whose reasoning cannot be switched off. Moving a Claude API workload to such a model can raise the number of output tokens billed if that workload previously ran without thinking. After the move, the effort parameter is the main control over how much is spent on thinking, and the `max_tokens` cap is not a substitute for it.